A Go service at a tractor-parts distributor asks Claude to turn an old supplier catalog into structured records, and 128,000 output tokens isn't enough to hold them all.

The developer can raise that cap with extended output, a beta feature found only on the Message Batches API. Sending the beta header `output-300k-2026-03-24` lifts a batch request's output cap from 128,000 to 300,000 tokens. In Go and C# the field is named `MaxTokens`, in Java and PHP it is `maxTokens`, and the API parameter is `max_tokens`.

Model choice needs checking before submission. The model must have a batches ceiling in the output limits table. With Claude Opus 5.6 or Claude Sonnet 5.6, asking for more than 128,000 output tokens fails even when the header is present, and the developer might not see that error until the batch ends.